On hotel Wi-Fi, a freelance game developer named Tomás starts a Claude Code cloud session from his local repository. The launch fails with a message ending `The GitHub App preflight failed transiently (network or service hiccup) — retry in a moment to start from GitHub instead`.

His first move is to wait a moment and run the same command again. The preflight is Claude Code's check that the cloud service can clone the repository from GitHub. Once it passes, the session can start from a GitHub clone, and the failed upload of his local copy stops blocking the launch.

If several retries fail, Tomás should read the beginning of the message, for example `Could not upload repo bundle (<error>)`, which names what stopped the upload. When that cause is something he can fix, fixing it lets the session start from his local repository instead.